Asking Claude for a morning digest widget for the iOS or iPadOS Home Screen creates an ongoing cost against plan usage. Every time the job behind the widget runs, it counts toward the usage limits, and beyond those limits it draws on usage credits when credits are enabled. That job is a scheduled task, which Claude sets up for this kind of content. The feature, Claude-made widgets, is a beta for Pro, Max, and Ultra plans.